**Repeating a Claude Tag attachment returns the existing Bundle Target**

Suppose a Claude Tag Bundle is attached to a Slack channel, and the same attach request is sent a second time. The response is the Bundle Target that already exists, meaning the object that represents that attachment. A Slack workspace that already has the Bundle behaves the same way. This is how the beta Claude Tag API's Attach Bundle endpoint, `POST /v1/organizations/claude_tag/bundles/{bundle_id}/targets`, treats a duplicate.